**What do you actually get for video and audio if you use Zoom's UI Toolkit instead of building the interface yourself?**

According to the pre-built video UI guide in the Zoom plugin (found in the partner-built folder of Anthropic's knowledge-work-plugins repository), the Zoom Video SDK UI Toolkit covers the core media features out of the box. The video grid offers gallery and speaker views and switches between them automatically. Audio controls handle mute and unmute, device selection and background noise suppression. Video controls let a user turn the camera on or off, choose a device and apply virtual backgrounds. Screen sharing works for a whole screen or a single window and supports annotation.